A clinical affairs manager at a small device maker has to produce the written plan for a study of a new product and is starting from an empty document. She asks whether any of Anthropic's healthcare tooling is aimed at that task.

The `clinical-trial-protocol` skill in the Claude for Healthcare plugin is. The plugin's README lists it for pharma users and describes its job as: "Generate FDA/NIH-compliant clinical trial protocols for devices or drugs." Devices are named alongside drugs, so her study is within its stated range. The compliance wording is the README's own description of the skill. It sits next to the README's notice that the plugin is experimental, provided as-is for evaluation against test or sandbox systems, and not validated for clinical use. The skill is found at `skills/clinical-trial-protocol`.